Mei is writing a Windows app for a dance school and wants to draw her own overlays onto every frame of a participant's video before showing it. Letting the SDK paint the window would leave her nothing to draw on.

The Raw Data Pipe of the Zoom Video SDK for Windows gives her the frames. The partner-built Zoom plugin's Windows reference (anthropics/knowledge-work-plugins) labels it advanced: the app receives YUV420 frames and must render them itself. Mei subclasses `IZoomVideoSDKRawDataPipeDelegate`, overrides `onRawDataFrameReceived`, and subscribes her renderer to the user's video pipe:

```cpp
class MyRenderer : public IZoomVideoSDKRawDataPipeDelegate {
    void onRawDataFrameReceived(YUVRawDataI420* data) override {
        // Convert YUV to RGB, then render with GDI/DirectX/OpenGL
    }
};

IZoomVideoSDKRawDataPipe* pipe = user->GetVideoPipe();
pipe->subscribe(ZoomVideoSDKResolution_720P, myRenderer);
```

Each frame arrives as a `YUVRawDataI420*`. Her code converts it from YUV to RGB and then renders it with GDI, DirectX or OpenGL.